**Deferring a hook's execution in the Python Agent SDK**

To defer execution from a hook callback, return a dictionary whose `async_` key is set to `True`. A timeout can go alongside it under `asyncTimeout`, and that integer counts milliseconds rather than seconds:

```python
return {"async_": True, "asyncTimeout": 5000}
```

Here the timeout is 5,000 milliseconds. The CLI receives the first key as `async`, because the Python Agent SDK strips the underscore on the way out, so your own code keeps the underscored spelling. The `TypedDict` that describes this return value is called `AsyncHookJSONOutput`, and only `asyncTimeout` is optional in it.